`--scope "org:admin"` and `--admin` are two flags of `ant auth login` in the Claude API's `ant` CLI, and they treat OAuth scopes in opposite ways. The first is a replacement: the login drops the scopes it would otherwise ask for and requests `org:admin` by itself, producing a token that cannot call Claude. The second, which requires `ant` 1.39.0 or later, is an addition that puts `org:admin` alongside the scopes already being requested.